A Compliance Access Key (`sk-ant-api01-...`), the credential that Claude Enterprise organizations use for the Compliance API, keeps the scopes it was created with for its whole life. Scopes are the permissions selected at creation, such as `read:compliance_activities` or `read:compliance_org_data`, and none can be added or removed afterward. Changing permissions means replacing the key in two steps: create a new key with the scopes you want, then delete the old key.